The Reader role assignment for Anthropic's app can be the reason a Microsoft Azure subscription fails verification in Claude Platform's Verification Portal. The portal supplies two setup commands, and the problem to look for is a Reader role granted by some other route, for example through the Azure portal. The fix has two steps: delete that role assignment, then have an owner of the subscription rerun the second of the two commands.